An elevator maintenance app gives Claude a thick repair manual as its system prompt along with a dozen tool definitions. It runs on Claude Fable 5 and changes the request-wide effort level with the severity of the fault. After such changes, even the manual is sometimes processed afresh.

What a top-level effort change does to the prompt cache depends on the model. On Claude Opus 5, Claude Sonnet 5, Claude Fable 5, Claude Mythos 5 and earlier models, it can miss the cached tools and system prompt as well as the messages. On other Claude models, such as Claude Fable 5.2, the cached tools and system prompt are kept, though messages can still miss.

To protect the manual on Claude Fable 5, the developer keeps top-level effort constant. Guidance added to the latest user message leaves tools, system prompt and messages cached.